**Q: We're testing a device for an indication it hasn't been cleared for. Does anything extra have to go along with the protocol under the FDA Clinical Protocol Template in anthropics/healthcare?**

Yes, a summary or report of test validation studies. The template, part of the clinical-trial-protocol skill in Anthropic's anthropics/healthcare repository, states the rule in Section 6.1.1, Study Intervention Description: "If a device has not been approved or cleared for the indications the protocol is designed to investigate, then a summary/report of test validation studies should accompany this protocol." The condition is tied to the indications under investigation, so what matters is whether the device's approval or clearance covers the use your trial is studying.